# Troubleshooting: Code Review for Claude Code isn't starting

Code Review for Claude Code reviews GitHub pull requests (PRs) and comments on the lines where it finds issues. The entries below cover cases where setup or a review doesn't go as expected.

**The organization can't use the feature.** Code Review is offered on Team and Enterprise plans. An organization that has zero data retention enabled can't use it.

**Setup finished instantly, with no GitHub window.** When Code Review turns on right away and nothing else opens, the organization has already linked the Claude GitHub App or added repositories. Click "Add" above the repositories table to include more repositories.

**It's unclear whether setup worked.** Open a test PR. If the repository uses an automatic trigger, a check run called **Claude Code Review** should show up within a few minutes. If it uses the Manual trigger, nothing starts until someone comments "@claude review" on the PR.

**An "@claude review" comment had no effect.** Check each of these conditions:

- The comment is a top-level PR comment. An inline comment on a diff line doesn't trigger a review.
- The text "@claude review" comes at the very start of the comment.
- The person who commented has write access to the repository.
- The PR is open and is not a draft.

This comment fails because the phrase isn't first:

```
Looks ready to me. @claude review
```

**All conditions are met, but the new review hasn't begun.** A review may already be running on the PR. In that case the request waits in a queue until the in-progress review completes.